Ten tools let Claude work with meetings, memos and summaries from Vibe Bot and Vibe Dot. For meetings there are `get_meeting`, `get_meeting_outline`, `list_meetings`, `search_meetings` and `search_meeting_transcript`. Memos are covered by `get_memo`, `list_memos` and `search_memos`, while summaries have `get_summary` and `list_summaries`. This set of tools belongs to the Vibe AI plugin, listed in the Claude marketplace.